**The seat for higher usage limits on seat-based Enterprise plans**

A member of a legacy seat-based Claude Enterprise plan who needs the core Enterprise features with the base usage limits is covered by the Standard seat. Someone who needs higher usage limits while keeping everything that Standard offers fits the other seat type, called Premium. This choice exists only for organizations on the older seat-based plans, because new Enterprise contracts no longer offer either seat type.